**Questions and answers on Anthropic's guide "Claude for the legal industry"**

**What does the guide contain?**
It walks through each Claude product, presents customer examples from across the legal industry, and shares tips on how to roll out Claude inside an organization.

**What argument does its foreword make?**
Anthropic contends that the legal profession has reached an inflection point. The work is getting more demanding, with matters growing more complex, clients expecting faster turnaround and hiring becoming harder than it used to be. AI, in Anthropic's view, has matured into a practical tool that can help on all three fronts.

**Does the guide take a position on when to adopt AI?**
Yes. Its position is that firms and legal departments that adopt AI thoughtfully now will be better positioned for what comes next.

**What evidence of long-term adoption does it cite?**
The guide points to the 2026 FTI Consulting / Relativity General Counsel Report, according to which generative AI use among CLOs (chief legal officers) rose from 20% in 2023 to 87% in the 2026 edition.

**How does it describe the systems that lawyers work in?**
Legal work is said to run on a broad stack. The guide lists five kinds of system: contract lifecycle systems, research platforms, document management, e-discovery and data rooms. Layered over them are the precedents and house style specific to each firm.